**Q: My hook adds permission rules that last only for the session. I assume any such rule blocks `/tui` in Claude Code, right?**

Only some do. `/tui` restarts the Claude Code process to switch renderers, and it refuses with the reason `permission rules set for this session only` when a permission update from a hook or an SDK caller added **deny** or **ask** rules with the `session` destination.

Allow rules scoped to the session are treated differently and don't cause the refusal. The switch can go ahead, the restart discards those allow rules, and Claude Code prompts you again for what they had covered. If deny or ask rules are the blocker, run `/tui fullscreen` or `/tui default` in a session started without them.